**`resultType` in `DiscoverResult`**

`resultType` is a string field of `DiscoverResult`, the Model Context Protocol (MCP) answer to `server/discover`. It indicates the type of the result, which lets the client determine how to parse the object. Servers implementing protocol version 2026-07-28 MUST include it. A server on an earlier protocol version does not send the field, and for backward compatibility a client receiving such a result MUST treat the missing value as `"complete"`.

```json
"resultType": "complete"
```